A revoked setup token still counts as a setup token when you decide which Claude Enterprise MCP tunnel images get a TLS-intercepting forward proxy's certificate authority (CA), provided the setup component created the running install's CA. Such an install follows the setup token rules: `tunnel-gateway` when the tunnel client is exempt from inspection, and both `tunnel-gateway` and `tunnel-client` when all connections are inspected. Without the forward proxy's CA, a later setup run can fail.